Two search tools, `search_papers` and `search_trials`, and three report tools, `create_report`, `list_reports` and `get_report`, make up a set of five. This is the tool list shown on the Claude marketplace page for the Elicit plugin, which can be added to Claude to search and analyze scientific papers.